# Worked example: fetching 120 endpoints and summarizing them in Python

This walkthrough follows the corrected async API client that Claude wrote as a code reviewer in the Claude Cookbook "Memory & context management with Claude Sonnet 4.6" (published May 22, 2025), a demo of the memory tool, which keeps Claude's notes in files across conversations.

**Step 1: one result type.** Successes and failures share a dataclass, so each result has the same structure:

```python
@dataclass
class FetchResult:
    endpoint: str
    status: int = 0
    data: Any = None
    error: str = None

    @property
    def is_success(self) -> bool:
        return self.error is None
```

The client's `fetch_endpoint()` method fills `status` and `data` on success, or `error=str(e)` on an exception.

**Step 2: fetch concurrently.** The body of `fetch_all()` opens an `aiohttp` session, builds a task per endpoint, and awaits them together:

```python
async with aiohttp.ClientSession() as session:
    tasks = [self.fetch_endpoint(session, endpoint) for endpoint in endpoints]
    results = await asyncio.gather(*tasks)
    return results
```

**Step 3: split and summarize.** The test script repeats six endpoints 20 times for 120 requests, one of them `invalid/endpoint`, and states an expectation of 100 successes and 20 errors. Failures are not dropped, so the caller separates them:

```python
results = await client.fetch_all(endpoints)
successes = [r for r in results if r.is_success]
errors = [r for r in results if not r.is_success]
print(f"Summary: {AsyncAPIClient.get_summary(results)}")
```

`get_summary()` is called on the class because it is a `@staticmethod` that receives the list as its parameter and reads no instance state. Its dictionary has four keys: `total_responses`, `successful`, `errors` and `success_rate`. An empty list yields a `success_rate` of 0.